A language-learning startup has a repository that provisions the Claude Console organization behind its tutoring app. Its staff now also use Claude in Slack, and the sole infrastructure developer assumes she can add the Slack settings under the provider block that already works.

That block describes only one of two organizations. A Claude Console organization is separate from a Claude Enterprise organization, and the Claude Tag API, which is in beta, is available to Claude Enterprise organizations only.

The Anthropic Terraform provider handles this case with its multiple identities feature. She writes a provider block for each organization: one for the Console organization and another for the Enterprise organization. The Enterprise block takes that organization's ID in `organization_id` and needs an Enterprise Admin API key for the same organization. Both organizations can then be managed with the one provider.